# Two processes, two configs: the proxy and the tunnel client

On Docker Compose, a Claude Enterprise MCP tunnel runs a proxy (`mcp-proxy`) and a tunnel client, and each reads its own YAML file. The reference versions fit together as a pair.

```yaml
# config/mcp-proxy.yaml
listen_addr: ":8080"
log_level: info
shutdown_timeout: 30s
local_tunnel_client: true
tls:
  cert_file: /data/tls.crt
  key_file: /data/tls.key
routes:
  docs: http://docs-mcp.example.corp:8080
upstream:
  allowed_ips:
    - 10.0.0.0/8
```

```yaml
# config/tunnel-client.yaml
relay:
  tunnel_id: ${TUNNEL_ID}
  token_file: /etc/tunnel-client/connect-token
proxy:
  url: http://mcp-proxy:8080
  allow_non_loopback: true
drain_timeout: 60s
servers:
  - name: docs
```

Port 8080 links them: the proxy listens on `:8080`, and the client's `proxy.url` is `http://mcp-proxy:8080`, with `allow_non_loopback: true` beside it. Each side has a time setting, `shutdown_timeout: 30s` for the proxy and `drain_timeout: 60s` for the client. Setting `local_tunnel_client: true` makes the proxy refuse any key in its file that it doesn't recognize. In the client file, `${TUNNEL_ID}` stays exactly as shown, and `token_file` names the path of the connect token.

The values that you adapt are the routes and the IP ranges. At least one route is required. Its name is limited to lowercase letters, digits, and hyphens, and its URL is a scheme, host, and port without a path. A route with an `https://` URL additionally needs the proxy setting `include_system_cas` or a mounted `ca_file`.

The range `10.0.0.0/8` is an example. `upstream.allowed_ips` guards against server-side request forgery, so replace it with the tightest ranges that still include your routed servers.

Finish by setting permissions on both files:

```bash
chmod 644 config/*.yaml
```